Suppose a colleague needs to see an artifact you built in a Claude chat, and your organization is on a Team or Enterprise plan. The colleague has to be a user in your organization and has to sign in with their Team or Enterprise account before the link will open. An artifact made in a project additionally requires access to the project. These are the audience rules for legacy artifacts, meaning artifacts made in a chat, and the button that creates such a link is labeled "Share & copy link."